**Safe starting config for a Managed Agents environment, C#?**

Cloud, limited network. Don't know yet whether the job will need package installs or specific hosts.

**Answer.** Begin with limited networking and none of its options set. The beta call in the C# SDK is:

```csharp
using Anthropic.Models.Beta.Environments;

var environment = await client.Beta.Environments.Create(new()
{
    Name = "my-dev-env",
    Config = new BetaCloudConfigParams { Networking = new BetaLimitedNetworkParams() },
});
```

`BetaCloudConfigParams` makes it a cloud environment, and `BetaLimitedNetworkParams` selects limited networking. The settings `AllowedHosts`, `AllowPackageManagers` and `AllowMcpServers` exist for jobs that require them, and each should be set only if yours does. Since you don't know yet, leave all three out. Create the environment during setup and store `environment.ID`, because Claude Managed Agents sessions reference it by ID.